**Finding one app's Claude data in a Mac export**

To locate the Claude Office add-in data for one app, such as Excel, in an export from a Mac, open the folder named for that app; sandboxing gives every Office app its own history. The next level is the website, and a suffix like `_8443` there records a non-default port, which counts as a separate origin with a separate store. Below that sit five folders: `claude-chat-history`, `claude-local-skills`, `claude-mcp-gateways`, `claude-memory` and `local-storage`, the last holding only that origin's local storage. This arrangement comes from `scripts/export-addin-data.sh` in Anthropic's `claude-for-msft-365-install` plugin.